# Questions from endpoint teams about the Claude Science desktop app's files

These answers describe the standalone Claude Science desktop app, which has closed.

**Which file carries managed settings, and where is it?**
Settings that can be deployed through device management go in config.toml, in the app's default data folder. The path is `~/.claude-science/config.toml` on macOS and Linux and `%USERPROFILE%\.claude-science\config.toml` on Windows.

**Is a missing config.toml a fault?**
No. The app starts without the file, and every key in it is optional.

**Does one path cover the app in a Windows allow-list?**
It takes two: the program folder, `%LOCALAPPDATA%\Programs\ClaudeScience`, and the data folder. The second is needed because components that the app runs, the app window engine and the sandbox launcher among them, are unpacked there.

**Why do two Macs show the program running from different paths?**
They open Claude Science differently. A Mac that opens it in a browser tab runs the copy at `~/.claude-science/bin/claude-science`, while a Mac that opens it in its own window runs the program from inside the app.

**Where is the Mac app itself?**
Look for **Claude Science** in the **Applications** folder, or in the **Applications** folder within the member's home folder.

**Where would an unsent message draft be on a Mac?**
When Claude Science opens in its own window, drafts are part of the window's page storage in `~/Library/Application Support/Claude Science`. The same folder stores window settings and logs.